A solutions architect sketches a hierarchy in which a lead agent delegates to managers, who delegate to their own helpers. He also wants one dropdown to change every agent's model.

Claude Managed Agents doesn't allow the nesting. A multiagent roster, the list of agents that a coordinator can spawn as session threads, is flat: it holds 1 to 20 entries, and a roster agent cannot have a roster of its own (depth limit 1).

The road trip planner quickstart in anthropics/claude-quickstarts uses a single entry:

```markdown
multiagent:
  type: coordinator
  agents:
    - ./plan-reviewer.md
```

Its model picker overrides the planner only, whose stored model is `claude-sonnet-5`. The reviewer thread always runs the reviewer agent's stored model, `claude-opus-5`, whatever the picker shows.